Halfway through a course exercise, Mateo has filled in his client code but doesn't know what to type to check it, or what a good result looks like on screen.

He is following the Model Context Protocol (MCP) example project in the Claude Academy course on Claude with Google Cloud's Vertex AI. The Python client file includes a testing harness that connects to the MCP server and runs commands against it. Once the harness calls `list_tools()` and prints the result, he runs:

```
uv run mcp_client.py
```

The output should be a list of the server's available tools with their descriptions and input schemas. In this project he should see tools like `read_doc_contents` and `edit_document`, which were defined in the example's own MCP server. Seeing them listed verifies that his client's tool listing works against the server.